**Q: For prompts that shouldn't activate my Agent Skill, can I just use unrelated stuff?**

Unrelated prompts are weak tests. The most valuable should-not-trigger eval queries are near-misses: prompts that share keywords or concepts with your skill but actually need something different.

Near-misses test whether the skill's `description` is precise and not just broad. Take a CSV analysis skill and this prompt: "can you write a python script that reads a csv and uploads each row to our postgres database". It involves a CSV, yet the task is database ETL and not analysis. An over-broad description could trigger there, which a completely unrelated prompt is too easy to reveal. Favor near-misses among your 8-10 should-not-trigger queries.